**`remoteControlAtStartup` in Claude Desktop**

`remoteControlAtStartup` is a setting that affects whether new local or SSH sessions in the Claude Desktop Code tab connect automatically to Remote Control, the feature that lists a session on your other devices. New sessions follow the **Use Remote Control from your phone and other devices** dropdown, unless the key is `false` in managed settings:

```json
{
  "remoteControlAtStartup": false
}
```

Until you save a dropdown choice, Desktop uses the key's value from your user or managed settings.